Priya maintains a booking app for a chain of yoga studios, and she uses Claude only inside her editor while writing features. Lately she learns about production failures from annoyed studio owners, often a day or two after customers first hit them. She wonders whether the assistant that writes her code could also keep watch once that code is live.

It can. Claude is not limited to writing code in an editor: it can also monitor production applications and automatically fix errors as they occur. The result is an automated debugging workflow that can catch and resolve issues before they impact users. In the version taught in the Claude with Amazon Bedrock course, a GitHub Action runs every day, fetches CloudWatch logs from the last 24 hours, has Claude attempt a fix for each unique error, and opens a pull request that Priya reviews before merging.